**`action.yml` and `src/index.ts` in the Claude Code base action**

`action.yml` and `src/index.ts` are the two core components that the CLAUDE.md file of the Claude Code base action names. The base action, in the `base-action` directory of anthropics/claude-code-action, runs Claude Code within GitHub workflows. `action.yml` is the action definition: it defines the inputs, the outputs and the composite action steps. `src/index.ts` is listed under the heading of prompt preparation, and it runs Claude Code with specified arguments.